**SEP-2260 at a glance**

SEP-2260, titled "Require Server requests to be associated with a Client request," is a Standards Track proposal for the Model Context Protocol (MCP). The MCP Transports Working Group created it on 2026-02-16, Caitie McCaffrey sponsored it, and its status is Final. It is kept as a historical record of the design as accepted, so protocol changes made after finalization do not appear in it. The current MCP specification and its changelog hold the authoritative requirements.